The help screen at a parking garage's pay station runs on C# and asks Claude to explain tariffs. Its developer wants four outcomes: log a rejected request, show "service trouble" when Anthropic has a problem, show "no connection" when the line drops, and fall back to a generic notice.

The Anthropic C# SDK has a class for each outcome, and every name starts with `Anthropic`. `Anthropic4xxException` is the shared parent of all 4xx exceptions, `Anthropic5xxException` covers status 500 or higher, `AnthropicIOException` signals a network failure, and `AnthropicApiException` is the base.

```csharp
try { /* Claude API call */ }
catch (AnthropicRateLimitException) { /* 429: back off */ }
catch (Anthropic4xxException) { /* other 4xx */ }
catch (Anthropic5xxException) { /* >=500 */ }
catch (AnthropicIOException) { /* network */ }
catch (AnthropicApiException) { /* fallback */ }
```

The 429 clause sits above `Anthropic4xxException` because rate limits are retryable, except a 429 from a monthly spend cap.